# The Job Post Structure Guide: An Overview

Anthropic's Small Business plugin, published in the GitHub repository anthropics/knowledge-work-plugins, contains a skill called job-post-builder. One of that skill's reference files is the Job Post Structure Guide, which Claude is told to use for every job post. The guide states its goal as "a posting that attracts strong, self-aware candidates — not one that checks an HR box."

The recommended structure has seven parts, in this order:

1. Opening Hook
2. About the Company
3. About the Role
4. What You'll Do
5. What We're Looking For
6. Compensation + Benefits, which appears only if compensation has been provided
7. How to Apply

The sequence begins with the reason the job exists, moves through the employer, the work and the qualifications, and finishes with the application step. That final part is the shortest. The guide asks for one clear sentence containing a link or an email address, with no hoops for the applicant.

Two writing principles, length and tone, apply across all seven parts. On length, the guide calls 400–700 words the sweet spot, and it gives a reason for staying away from each extreme: a post under 300 words feels thin, and one over 900 words loses candidates.

On tone, the instruction is to match the company's voice, since a startup sounds different from a regulated enterprise. If Claude is unsure which voice fits, the guide offers two routes: ask the user, or infer the tone from any existing materials Claude has already found.